The `messages/count_tokens` endpoint of the Claude API, which estimates a request's input tokens before it is sent, applies a model-dependent rule to `thinking` blocks (Claude's recorded reasoning) from previous assistant turns. If the model named in the request keeps all prior turns of thinking, those earlier blocks are included in `input_tokens`. If the model keeps only the last turn, the API strips the earlier blocks, and they add nothing to the total.